The last chance to save recent agent files during a database restore of self-hosted Claude Managed Agents comes before one particular step. Compare each session's creation time with the time of the backup: sessions created since then will lose their `/workspace` contents for good. This happens even with idle cleanup off, so copy whatever you want to keep first. The step that performs the deletion is starting the sandboxes.